A developer named Kofi maintains a weather lookup server in TypeScript. It remembers nothing between calls, yet it hands every client an identifier that the client must send back. He has been thinking of writing middleware to strip that identifier out.

The middleware is unnecessary, because the Model Context Protocol (MCP) TypeScript SDK has a stateless mode. The identifier is MCP's session ID, carried in the `Mcp-Session-Id` header, and stateless mode simply means that the server does not generate one. SEP-2567 (created 2026-03-11, status Final) cites this setting for TypeScript:

```typescript
sessionIdGenerator: undefined
```

Kofi's server holds no state, so he has nothing to migrate. An HTTP server that does keep session-scoped state must move to explicit handles under SEP-2567: a `create_*` tool returns an ID, and stateful tools accept that ID as a parameter.